A freelance developer, Kenji, has been asked to help a client handle its freee data through Claude. He has never used freee's programming interface, and he wants both reference material and some guidance on how the calls are made.

The official freee plugin in the Claude plugin marketplace supplies both. It comes with API references and task recipes, and its purpose is operating the freee API via MCP. Its Japanese description names two things that it provides: detailed API references, and a guide to making API calls using freee-mcp.

For Kenji, the references cover the detail of the API and the guide covers calling it with freee-mcp. He adds the plugin with the "Add to Claude" button on its claude.com listing, and it works with freee products through the freee Remote MCP server.